**`hillclimb` token spend versus evaluation spend**

`hillclimb`'s own token use can be the larger part of a search's price. For Anthropic's first tau2-bench retail search, this Claude API skill command consumed $228 USD in its own tokens and $179 USD in evaluation runs. In return, moving from Claude Opus 5 to Claude Sonnet 5 at `low` effort cut the agent's tokens alone from $0.135 to $0.047 USD per task. Scaled to 10,000 conversations a month, about $1,350 USD became $470 USD.